One pair of C++ lines covers log collection for Zoom SDK apps on Windows, macOS and Linux, according to "SDK Logs & Troubleshooting" in the Zoom plugin (knowledge-work-plugins repository, Anthropic). The first switches logging on, and the second gives the log files a prefix:

```cpp
initParam.enableLogByDefault = true;
initParam.logFilePrefix = L"zoom_sdk";
```

The switch on desktop is therefore named `enableLogByDefault`, unlike the `enableLog` field that the plugin's iOS and Android examples use.